**`skills` on a Terraform-managed agent: the default version**

`skills` is the agent argument, in the Anthropic Terraform provider, where you list the skills that a Claude Managed Agents agent uses. A skill listed there may come with a `version`. When it has none, the agent uses the skill's latest version. For a skill published by `anthropic_skill`, a new latest version appears with each apply that changes a file, and `latest_version_id` identifies it.